A Model Context Protocol (MCP) party may attach task metadata to a request that reaches a receiver with no task support. Under SEP-1686, the Tasks proposal created on 2025-10-20, that receiver disregards the metadata, and the sender can fall back to waiting for the original request's response. What enables the fallback is an absence: receivers lacking task support do not send `notifications/tasks/created`, the notification that otherwise reports a task was created and polling can begin. This behavior is from the historical record of the experimental feature shipped in the `2025-11-25` specification.